**Send Events URL on Claude Platform on AWS**

On Claude Platform on AWS, the Send Events endpoint of Claude Managed Agents (beta) accepts POST requests at a regional hostname. The AWS region is placed between `aws-external-anthropic.` and `.api.aws`, and the path after the host is the same `/v1/sessions/{session_id}/events` that the Claude API uses.

```
https://aws-external-anthropic.$AWS_REGION.api.aws/v1/sessions/$SESSION_ID/events
```

Here `$AWS_REGION` holds the region and `$SESSION_ID` holds the session that receives the events.